The `cold-start-interview` skill of Anthropic's ip-legal plugin has a message for non-lawyer users, delivered once rather than on every output. It says they can use every feature, but two things change. Outputs are framed as research for attorney review rather than verdicts. The plugin also pauses before steps with legal consequences, which it lists as sending an assertion letter, filing a takedown, filing a mark and making a clearance call. At those points it asks whether the user has reviewed the step with an attorney and prepares a short brief for that conversation.